**I'm wiring up a cleanup script for our skills. What exactly do I have to pass to the Claude API so it knows which skill version to delete?**

Two values, and both go in the URL path. The Delete Skill Version endpoint in the beta Claude API, `DELETE /v1/skills/{skill_id}/versions/{version}`, has two path parameters, each a string. The first, `skill_id`, is the unique identifier for the skill. The second, `version`, picks out which version of that skill gets deleted.

In a shell script, that usually means two variables dropped into the URL:

```bash
https://api.anthropic.com/v1/skills/$SKILL_ID/versions/$VERSION
```

By default `version` is a version ID. Requests that carry the `skills-2025-10-02` beta header use a Unix epoch timestamp there instead.